# Study sheet: four optional parameters in a batched request's `params`

A request inside a Message Batch (Claude API, beta `POST /v1/messages/batches`) holds its Messages API settings in `params`. Beyond `model`, `messages` and `max_tokens`, these four optional fields are worth knowing by name. Each also accepts null.

**`billing_policy`** names the organization that pays. The default, `"bill_to": "self"`, bills your organization as usual, and leaving the field out does the same. The value `{"type": "billing_policy", "bill_to": "user_profile"}` bills the customer behind the profile in the `anthropic-user-profile-id` header. When that customer has no Anthropic organization linked to the profile, or has not allowed your organization to bill it, the request is rejected and is not charged to you. Message Batches does not currently support `"bill_to": "user_profile"`.

**`cache_control`**, set at the top level of `params`, marks the last cacheable block in the request with a cache_control marker automatically.

**`compaction`** configures summarizing. On `POST /v1/messages`, setting it causes the conversation in `messages` to be summarized. The response holds nothing but the `compaction` block, and its `stop_reason` is `"compaction"`. Subsequent requests send the block first in `messages` and leave out the messages it replaces. It cannot be used together with `context_management`.

**`container`** identifies a container for reuse across requests. Its value is a string or a `BetaContainerParams` object.

Self-test:
1. Which field has a value that batches do not currently support? (`billing_policy`)
2. Which field excludes `context_management`? (`compaction`)
3. Which field acts on the last cacheable block? (`cache_control`)